**Q: My hook returns an allow for an MCP tool call. In a Cowork cloud session running auto mode, that settles it and the call goes through, doesn't it?**

Not as of Claude Code 2.1.314. That release changed auto mode in Cowork cloud sessions so that a hook's allow of an MCP tool call counts as no answer. With no answer from the hook, the decision passes to auto mode's classifier or to a permission prompt. Keep the conditions in view, because the change is described narrowly: it concerns auto mode, in Cowork cloud sessions, when a hook allows a call to an MCP tool.